**Thinking defaults differ by Claude model**

The thinking default is what a Claude model does when a Claude API request leaves out the `thinking` parameter, and it depends on the model. Some models keep thinking off until `thinking` is set. For those models, a request without the parameter yields a response without a thinking block. When blocks are missing, confirming whether the chosen model thinks by default is one of the checks to make.